Darius has inherited an AWS account from a departing engineer and has found an agent on Amazon Bedrock that nobody on the team remembers. He wants to know who made it.

The Anthropic Terraform provider (public beta) answers through the `created_by` attribute of `anthropic_beta_bedrock_agent`, its data source for a Managed Agents agent on Amazon Bedrock. The attribute names the caller that created the agent. It is the same on every version, so any version will do, and it is null when no creator was recorded.

It has four nested forms, several of which carry an ARN, the AWS identifier of a resource:

- `iam_user_actor` has `arn` and `iam_user_id`.
- `person_actor` has `issuer`, the person's identity provider, and `subject`, their subject at that provider.
- `role_actor` has `arn` and `role_id`.
- `root_user_actor` has `arn` only.

```hcl
output "creator" {
  value = data.anthropic_beta_bedrock_agent.found.created_by
}
```